**Starting a Claude Code self-hosted runner on Windows**

Windows has no default checkout directory for a self-hosted runner, so startup there needs an explicit `--base-dir`. Claude Code introduced this requirement in version 2.1.229, released on August 12, 2026. Self-hosted runner sessions gained another capability in that version: like managed environments, they began supporting Claude Code hooks supplied by the server.